A white-label chatbot builder serves hundreds of small businesses through one Claude API organization. The founder worries that a single abusive tenant looks the same as everyone else, and has only been tagging tenants in internal logs.

User profiles on Claude Platform address this. With them, Anthropic can distinguish one end customer's traffic from the platform's own traffic and from the traffic of every other end customer. That separation means a restriction or a ban can target a single user profile. To make it work, the chatbot builder includes the relevant user profile's ID on every request it makes for that business.

Order matters if a tenant later wants an Anthropic program such as the Cyber Verification Program. Access goes through a Verification Portal enrollment link, and a link can only be created for a user profile that already exists, so the profile comes first.